**Q: I've worked with APIs that clean up text before hashing it. I assume Anthropic's server normalizes memory content too, so a hash I compute myself won't match `content_sha256` on `anthropic_beta_memory`. Correct?**

That assumption is mistaken. The server applies no normalization, so a client that hashes the same bytes gets the same value.

In the Anthropic Terraform provider, the read-only `content_sha256` attribute of `anthropic_beta_memory` is the SHA-256 digest of the UTF-8 `content` bytes, written as 64 lowercase hexadecimal characters. A locally computed hash has two uses. One is a staleness check, where you compare your copy of the text with what is stored. The other is as the value of a `content_sha256` precondition, a condition that the stored memory must meet before an update applies.